**Giving PR Steward a private registry login**

Suppose a build installs packages from a private registry and PR Steward, which fixes pull requests with nobody watching, needs the login. Start by restricting that credential to only the hosts and permissions required to build and test, because pull request text written by other people could influence what PR Steward does with it. The login then goes into a Claude Tag bundle, which means Claude Tag must be set up and the bundle created first. Switching the bundle on for PR Steward completes the job; self-hosted environments additionally require a self-hosted Agent Proxy.